**Finding the Plugin version that members receive**

A Plugin can have several versions, and claude.ai serves one of them to members. To learn which one, a Claude Enterprise administrator reads the `BetaPlugin` object that the Plugins API returns. The newest version is listed under `latest_version_id`, and it is not always the version members get. The version actually served in claude.ai is identified by the string in `served_version_id`.